**How far to trust the failure count from self-hosted runners**

Whether a failure rate is dependable in a Claude Code self-hosted environment depends on runner lifetime. With `--drain-grace-sec` set above `0`, runners outlast their sessions and `rate()` gives a meaningful result. One-shot runners, using `--capacity 1` and `--drain-grace-sec 0`, exit moments after the session ends, and most increments vanish between Prometheus scrapes. On such a fleet, investigate every non-zero reading. The best-effort series in both cases is `claude_code_self_hosted_runner_sessions_failed_total`, which omits failures before spawn; those appear only in `session_init_errors_total`. The feature is a public beta for Team and Enterprise plans.